Sofia's team ships a desktop assistant that connects to Model Context Protocol (MCP) servers over HTTP. One server has twenty tools, and a single tool with a badly formed header annotation makes her code throw an error and show users none of them.

The annotation is `x-mcp-header`, which marks a parameter in a tool's `inputSchema` for mirroring into an `Mcp-Param-{name}` header. MCP revision 2026-07-28 defines the handling: clients using the Streamable HTTP transport MUST reject any tool definition in which an `x-mcp-header` value violates the constraints (an empty value or a `number`-typed parameter, for example). Rejection means excluding that tool from the result of `tools/list`, so one malformed definition does not prevent other valid tools from being used.

Sofia's client should return the nineteen valid tools, and it SHOULD log a warning with the rejected tool's name and the reason.